Keeping risky dependencies out of production is the stated aim of a set of security scores that Claude can return after one command. Each score falls on a 0–100 scale, and the scores span five dimensions that are described as critical, so that users can decide about packages in an informed way. This claim comes from the Claude marketplace listing for Socket, a dependency-scanning plugin built on the Model Context Protocol (MCP).